**I believe the Tally plugin for Claude can also pull in the responses people send, besides building forms. True?**

The tool list supports that. Among the 24 tools on the Tally plugin's listing in the Claude marketplace is `fetch_submissions`, whose name refers to retrieving submissions. A second fetch tool, `fetch_insights`, is listed next to it. The plugin also includes `search_documentation`, a tool named for searching documentation. These three sit alongside the tools for building and editing forms, such as `create_new_form` and `create_blocks`.